An attorney cite-checking a draft before filing needs to know where to start. Citations that came from a web search or from model knowledge, marked with `verify` in their tags, are more likely to be fabricated than ones a research tool retrieved, so they go to the front of the queue. Origin tags give the reviewer the quickest read on which citations to Shepardize first. This reasoning belongs to Anthropic's brief-section-drafter skill, in the claude-for-legal litigation-legal plugin, and it is why the skill forbids Claude from removing or merging the tags.